A draft trial protocol has to say how the study will be monitored, how quality will be assured and controlled, and how data and records will be handled. Claude covers these topics in roughly 40, 40 and 60 lines, as Sections 10.7, 10.8 and 10.9, when it follows `04-protocol-operations.md`. That file is the Step 4 reference of the clinical-trial-protocol skill, published in Anthropic's anthropics/healthcare repository on GitHub. The README labels the output "PRELIMINARY PROTOCOL ONLY" and also carries the notice "PROFESSIONAL CONSULTATION REQUIRED".